Priya supports two organizations on Claude Enterprise plans. In the first, staff can have Claude work on websites in their browser without anyone having changed a setting. In the second, which has enabled HIPAA, an analyst reports that the same browser feature is unavailable.

Both cases match the defaults for Claude in Chrome, the extension that lets Claude read, click and navigate websites for users. On Enterprise plans the extension is on by default, unless the organization has already disabled it. Organizations that have enabled HIPAA are the exception: there the extension stays off until an Owner turns it on. For the second organization, Priya asks an Owner to open Organization settings > Claude in Chrome and switch on **Enable for your team**, after reviewing the Help Center article "Use Claude in Chrome safely" on the risks of browser-based AI.